**Unmatched outbound requests in Claude Tag**

*If Claude Tag calls a site we never configured, I figured the request just goes out without credentials. Is that how it works?*

Only something that allows the request lets it out. Claude Tag blocks an outbound request when nothing allows it, meaning there is no rule, no domain entry, and no environment network access setting that covers it. A rule is the set of match conditions that Agent Proxy, the layer that injects credentials, checks against each outbound request. An environment is the sandboxed compute configuration a session runs in, including its network access setting. If a call from Claude is being blocked, those three are the things to check.